The same request field produces an error on Claude Opus 4.8 and can change pricing on Claude Fable 5.2. Sending `speed: "fast"` in a Messages API call fails on the older model, so retries and other calls that still target Claude Opus 4.8 must drop `speed`. On Claude Fable 5.2 the value is an opt-in: such calls can run under a separate set of prices, and deleting `speed` avoids that. Calls that never set it can stay as they are. The feature this value turns on is fast mode.